Ingrid has finished revising her forecasts for a homebuilder after a messy quarter. A client asks whether she now sits above or below other analysts, and how her view has shifted over the year.

Three notes in the `model-update` skill, part of Anthropic's `anthropics/financial-services` repository, address this. The skill tells Claude to check consensus after updating, to see how the revised estimates compare to the Street. Consensus is the combined forecast of the analysts covering a stock, and "the Street" refers to those analysts.

If the quarter was noisy, as Ingrid's was, Claude is to separate signal from noise in the estimate changes. The skill also says to track estimate revision history, and gives the reason: "it shows your analytical progression". The consensus check answers the client's first question, and the revision history answers the second.